**Refusing one tool call without ending a subagent's work**

To turn down a single action requested by a subagent that is working concurrently in Claude Code, press Esc at its permission prompt. The denial covers that tool call alone, so the subagent is not shut down. These prompts show up in the main session, labeled with the name of the subagent making the request, and approving one lets the work go on. This is how Claude Code handles permissions for background subagents.